**Why 16000 output tokens? Can I just raise it a lot?**

Raising the number alone can get the request refused. The agent loop in the Claude Cookbook's Python notebook "Multi-agent teams under latency pressure and budgets" makes non-streaming Messages API calls, waiting for each complete response from `client.messages.create`. The SDK rejects large non-streaming requests, so the notebook sets the limit like this:

```python
max_tokens=16000,  # the SDK rejects large non-streaming requests; stream for more
```

If your lead or helper agents need a larger output limit, change the call to streaming. If you keep 16000 and a response runs into it, the loop ends that agent and labels its final text as truncated, so you can tell when the limit was too small for your task.